Having other AI extensions in VS Code is worth considering when the Claude icon is nowhere to be seen. Switch those extensions off for the moment and look again at the editor's top right corner and at the Activity Bar. Turning them off is meant to be temporary: its purpose is to find out whether they conflict with the Claude Code VS Code extension.